**Q: Our buyer keeps copying a colleague on emails, and I never got around to adding her to the deal. Does the CRM cleanup in Anthropic's small-business plugin catch people like that?**

The associated-contacts check of the plugin's `crm-autopilot` skill covers this. It looks for people on recent emails or meetings with the deal's contacts who aren't themselves associated with the deal. The evidence it needs is an email CC or a meeting attendee whose domain matches the domain of an existing deal contact, so a colleague writing from the buyer's domain qualifies. The skill tells Claude to propose adding the missing person to the deal, and to create the contact in the CRM first if that person doesn't exist there yet.